**Reading the web versus acting on it**

Interacting with a webpage inside a browser environment that you operate is a job for the Claude API's browser use tool, a client tool whose calls your application executes. Getting live content with no handler code points to Anthropic's server tools instead. For the whole text of a given page or PDF, choose web fetch. For cited information past the knowledge cutoff, choose web search, enabled here in Python:

```python
import anthropic

client = anthropic.Anthropic()
response = client.messages.create(
    model="claude-opus-5-6",
    max_tokens=4096,
    tools=[{"type": "web_search_20260209", "name": "web_search"}],
    messages=[{"role": "user", "content": "What is the latest on the Mars rover?"}],
)
print(response.content)
```